**Q: Every Claude request shows up twice in my trace. Is the Anthropic SDK sending duplicates?**

Two entries can be two records of one request. With OpenTelemetry, the span that the Anthropic SDK emits in your application and the span from Claude API tracing share the same name, so they look like a repeat. To work out which is which, compare the span kind or the `service.name` value.

Another possible cause is a second library that also traces the SDK. If you have one, turn off either that library's tracing or the SDK's. In Python, this disables the SDK's spans for one client:

```python
from anthropic import Anthropic

quiet_client = Anthropic(open_telemetry=False)
```